A business owner whose social posts have just been staged in HubSpot is told two things by Claude. First, the posts are on the schedule and will go out automatically. Second, any one of them can still be cancelled or edited inside HubSpot, as long as that happens before its send time. The instruction to pass this on comes from the HubSpot staging reference in canva-creator, one of the skills in Anthropic's small-business plugin.